**Q: What cache read share should I expect depending on when I swap effort and add a tool?**

Anthropic measured four timings with a long triage agent on Claude Sonnet 5 and the 5-minute prompt cache. The changes were a switch from low to default effort plus one added tool. Compaction, which summarizes the context, triggered at 80,000 tokens.

| When the changes were made | Cache reads as a share of prompt tokens |
| --- | --- |
| Never | 91% |
| First request after the first compaction | 91% |
| The request that triggered compaction | 86% |
| Mid-session | 85% |

Only the first request after compaction matched the unchanged baseline. Going one request earlier, on the trigger itself, did almost as much damage as changing mid-session.